Someone moving from the terminal to the Claude Desktop Code tab will find Manual, Accept edits, Plan, and Auto as permission modes, and may notice that a mode from the Claude Code CLI is absent. The CLI carries every permission mode, while Desktop offers this particular one only after it has been set as the default. That conditional mode is `dontAsk`.